**My team runs several Craft.io workspaces. I assumed Claude could only read the backlog, and only in one workspace at a time. Correct?**

No on both counts, going by Craft.io's listing in the Claude marketplace. The backlog management capability of the Craft.io integration for Claude creates, updates and prioritizes work items, so it writes as well as reads. It also operates across all of your workspaces. The listing says this covers statuses, priorities, sprints, labels and custom fields. A request such as changing an item's status, raising its priority or updating its label falls within that capability, whichever of your Craft.io workspaces the item belongs to.